**How to change whether members can send thumbs up / thumbs down feedback (Claude Team and Enterprise plans)**

This procedure applies to organizations on a Claude Team plan or a Claude Enterprise plan. It changes whether the organization's members are able to submit feedback to Anthropic through thumbs up / thumbs down ratings.

**Who can do it.** You need to be a Primary Owner or an Owner of the plan. These are the roles that manage the feedback ability for an organization's members.

**What to change.** The control is a toggle for the setting called "Rate chats". Use that toggle to change the setting for your organization.

**What the change covers.** You are making the change for the organization. "Rate chats" determines whether members can submit feedback, so the effect of moving the toggle concerns the people in your organization and their use of the thumbs up and thumbs down ratings.

**What to read about the data.** The toggle manages the ability to submit feedback. For an account of what happens to feedback data, go to Anthropic's Privacy Center and open the article titled "How long do you store my organization's data?" It has more information on how Anthropic collects feedback data, how it uses that data, and how it stores it. An Owner who wants those details before choosing a position for the toggle can read the article first and then change "Rate chats".